Claude's part in reviewing sessions on a self-hosted Claude Managed Agents server is to return findings, and the act of pausing an agent belongs to your server. An agent that the server pauses automatically doesn't start again by itself, because resuming it takes an administrator. The risk detection setting that lets the server pause agents this way is automatic pause, and with that setting off no automatic pausing happens.